**`plainToken` and `encryptedToken` in Zoom URL validation**

`plainToken` and `encryptedToken` are the two fields a Zoom Team Chat bot's endpoint has to return when Zoom validates its URL. The chatbot setup example in the partner-built Zoom plugin (Anthropic's knowledge-work-plugins repository) says that if URL validation fails, the developer should ensure the endpoint returns both. Its handler does so this way:

```javascript
function handleUrlValidation(req, res) {
  const { plainToken } = req.body.payload;

  const encryptedToken = crypto
    .createHmac('sha256', process.env.ZOOM_VERIFICATION_TOKEN)
    .update(plainToken)
    .digest('hex');

  return res.status(200).json({
    plainToken,
    encryptedToken
  });
}
```